The recommended threshold framework in the variance-analysis skill of Anthropic's finance plugin pairs each comparison type with a percentage. Actual vs budget uses 10%, actual vs prior period uses 15%, actual vs forecast uses 5%, and sequential month-over-month (MoM) comparisons use 20%. Each comparison also has a dollar threshold that is specific to the organization. A variance triggers investigation when it exceeds either of the two thresholds.